The `LIMITED DATA` flag can be set under `## Seed documents` in a clinic's configuration file for Anthropic's legal-clinic plugin. Seed documents are the files that the supervising attorney uploaded for the clinic. When the flag is set, the `research-start` skill tells Claude to add this one-line note: "Clinic has fewer than 10 seed docs; your professor's precedent bank is thin — lean harder on primary sources and flag what's missing for your supervisor."